New hires at Ben's agency keep messaging him that they can't sign in to Claude Code, and he has been tallying the complaints in a spreadsheet.

Claude Code's OpenTelemetry export can do the counting. He enables telemetry and the logs exporter, which carries events:

```bash
export CLAUDE_CODE_ENABLE_TELEMETRY=1
export OTEL_LOGS_EXPORTER=otlp
export OTEL_EXPORTER_OTLP_PROTOCOL=grpc
export OTEL_EXPORTER_OTLP_ENDPOINT=http://localhost:4317
```

The `claude_code.auth` event is logged when `/login` or `/logout` completes. It carries `action` (`"login"` or `"logout"`), `success` (`"true"` or `"false"`), and `auth_method`, such as `"oauth"`. Ben filters for `action` `"login"` with `success` `"false"`, then groups by `error_category`, the kind of error when the action failed. A failure caused by an HTTP error also has `status_code`, which is a string. The raw error message is never included, so he can't get the exact wording from this event.